Meeting rooms at a coworking space are booked on a visual calendar. An assistant clicks a time slot, then needs another round trip just to see whether the slot turned green. The developer also considers returning the calendar export as some new block type.

The Claude API's browser use tool removes that extra trip. Any result other than a tab-management result (`new_tab`, `list_tabs`, `switch_tab`, `close_tab`) may also carry an `image` block, typically a screenshot taken after the action. The `left_click` result can hold its text acknowledgment plus the picture, so Claude receives the outcome without a separate `screenshot` call. Resize the image to fit the model's image size limits first, because the API rejects oversized toolset images rather than downscaling them.

The export idea won't work as a new block type. A member's `tool_result` may contain only `text`, `image` and `browser_state` content blocks.